Changing one rule about when a job may be retried means, for an on-call engineer, digging through service methods and then waiting on the build pipeline. He asks whether an agent could make such a change to a running system safely. Datadog's Temper, a kernel that verifies and deploys specifications written by agents, is designed to allow this, according to Sesh Nalla, Datadog's VP of engineering.

"The transition table is data, not spaghetti control flow buried in service methods," Nalla says. "Agents can change it dynamically, with safety, and hot-reload it without going through CI." A transition table records how an application moves between states, hot-reloading loads a change into a running system, and CI is continuous integration. In Temper, every spec passes four independent verification layers before the kernel will load it: symbolic reasoning, exhaustive state exploration, deterministic simulation, and randomized property testing.